While onboarding a freight customer, the team behind a Claude-based dispatch assistant starts drafting separate IAM roles for saving, removing and test-writing transcripts in the customer's Amazon S3 bucket. They want a session that saves files to be unable to erase them.

The Enterprise Frontier Safeguards (EFS) template for a customer-held bucket already makes that split inside one role, `anthropic-efs-${RoleDigest}-transcripts`. It conditions each S3 grant on the source identity, a label set on the session when the role is assumed:

- `anthropic-efs-transcripts` writes under `transcripts/`.
- `anthropic-efs-transcripts-removal` lists versions (`s3:ListBucketVersions`) and permanently deletes them (`s3:DeleteObjectVersion`) under `transcripts/`.
- `anthropic-efs-transcripts-check` writes, lists and deletes setup-check probes, only under `transcripts/test-setup/`.

A writing session therefore has no delete grant, and a setup check cannot reach beyond its probe prefix. The team can drop its draft roles, and the customer runs the file from the **Connect storage** dialog box.